**Why did Claude Code flag `rm -rf "$DIR"/*`? The variable just points at my build folder.**

The trouble is what happens when the variable is empty. With nothing in `$DIR`, the command turns into a removal from the filesystem root. Claude Code therefore treats a glob or a trailing slash placed directly under a shell variable as a critical-path removal, its term for an `rm` or `rmdir` aimed at a protected directory.

Positional parameters such as `$1` or `$@` get the same treatment when nothing in the command gives them a value:

```bash
rm -rf "$1"/*
```

For a variable like `$DIR`, you can use a literal path, or guard the expansion as in `rm -rf "${DIR:?}"/*` so the shell stops with an error when it's unset or empty.